To let Claude know that a tool is available, a developer using the Claude Messages API adds a JSON block to the request's `tools` list, and does so on each request. The block gives the tool a `name`, explains it in a plain-text `description`, and lists its parameters in `input_schema`. It may also carry `input_examples`, the one optional part of the four, which shows what a good input looks like. That JSON block is called a tool definition.